**Reacting to session, agent and error events in the Zoom Cobrowse SDK**

Five things can be listened for in the Zoom Cobrowse SDK: a session starting, an agent joining, an agent disconnecting, the session being terminated and an error occurring. The Zoom plugin's API reference, kept in Anthropic's `knowledge-work-plugins` repository, attaches a callback to each by passing the event name and a function to the SDK object's `on` method:

```javascript
cobrowse.on('sessionEnded', () => {
  // Session terminated
});
```

In the order above, the events are named `sessionStarted`, `agentJoined`, `agentLeft`, `sessionEnded` and `error`.